**Is the "Differentiated materials challenge" in Claude Academy's K-12 course a made-up practice scenario, or do I finish with something usable?**

You finish with something usable. The exercise, part of "AI Fluency for K-12 Educators," has you create material that you need for a real upcoming lesson. Suggested options include a read-aloud with discussion questions, a leveled text, a math station, a visual support, a practice set or a center activity.

A stretch goal takes your revised material further, into a student-facing-quality product: a lesson guide, center, project or worksheet. It should have clear directions, objectives, scaffolds and a check for understanding. You keep running the Description-Discernment loop (describe what you want, judge the response, describe again) until the product is something you would stand behind.